**Q: Do I really have to supply a GitHub token just to mount an open-source repo in a Managed Agents session?**

Not for a public repository. Version 0.48.0 of the Anthropic PHP SDK (2026-09-10) added support for mounting public GitHub repositories in Managed Agents sessions without an `authorization_token`. The change covered public repositories specifically.

That upgrade included two other additions you may run into. One was auto mode tool permissions for Managed Agents. The other was a new error code, `content_too_large`, for the web_fetch tool, so PHP code that handles web_fetch errors by code should account for that value. Both also start with 0.48.0.